**`.run()` and `.handleItem()` on the TypeScript SDK worker**

The worker returned by `client.beta.environments.work.worker(...)` in the Anthropic TypeScript SDK has two forms. `.run()` is long-lived and meant for a developer's own poller process:

```ts
import Anthropic from "@anthropic-ai/sdk";

const environmentKey = process.env.ANTHROPIC_ENVIRONMENT_KEY!;
const client = new Anthropic({ authToken: environmentKey });
const ctrl = new AbortController();
process.once("SIGTERM", () => ctrl.abort());

await client.beta.environments.work
  .worker({
    environmentId: process.env.ANTHROPIC_ENVIRONMENT_ID!,
    environmentKey,
    workdir: "/workspace",
    signal: ctrl.signal,
  })
  .run();
```

`.handleItem()` is the per-item form. It reads the `ANTHROPIC_*` env vars and services the one work item that something else already claimed.